**Showing how full a conversation is in a custom app**

When Noor works in Claude Code interactively, she likes the colored grid that shows what is taking up room in the conversation. She is now building a research assistant in Python and has started estimating sizes by counting characters.

She can drop the estimate. In the Python Agent SDK, `ClaudeSDKClient.get_context_usage()` returns a `ContextUsageResponse`, which includes the payload that Claude Code renders for the `/context` command in an interactive session. Next to token counts such as `totalTokens` and `maxTokens`, the payload carries display fields, including `color` and `gridRows`, which Claude Code uses to draw the usage grid.

```python
def summarize(usage):
    print(usage["totalTokens"], "of", usage["maxTokens"], "tokens")
    print(len(usage["gridRows"]), "grid rows")
```

Noor can use the counts alone or draw her own grid from the display fields.